**Multiple tool use blocks in one Claude message**

Multiple tool use blocks are a capability of Claude's tool calling. A tool use block is the part of an assistant message in which Claude requests that a tool be run, and one message can hold more than one of them. Several tools can then run in parallel, without a separate request for each. The Claude Academy course "Claude with Google Cloud's Vertex AI" warns that getting Claude to do this consistently can be challenging in practice. The course does not tie that observation to a particular model version.